**Automatic resuming when a resuming request fails**

Automatic resuming in the Claude SDK sends the follow-up requests that continue a paused Resumable Messages turn (beta header `resumption-2026-10-08`). If one of those resuming requests fails, the SDK call returns that request's error and no resumption token. With no token to send, the application can't pick up from the pause, so it has to start the turn again.